"Delete the stored credentials" is the final step of removing an MCP tunnel in Claude Enterprise, carried out after the tunnel is archived. It is done on every install of the tunnel stack, so that a new install doesn't use the certificate authority (CA) again. When no install uses the CA any longer, delete any backup of these credentials too.